**`--fork-session` when resuming a Claude Desktop SSH conversation from a terminal**

`--fork-session` is a Claude Code flag that continues in a copy of a conversation. It helps when you pick up a Claude Desktop SSH conversation from a terminal on the remote machine and aren't sure whether that conversation's Claude Code process is still running:

```bash
claude --resume --fork-session
```

Without the flag, don't run `claude --resume` while that process is running, because both processes then write to the same conversation. The flag separates only the conversation: both processes still work on the same files.